**`claude --safe-mode` as the first isolation test**

`claude --safe-mode` is the starting point for testing a Claude Code problem against a clean configuration. It opens a session with your customizations disabled, such as `CLAUDE.md`, skills, plugins, hooks, and MCP servers. A problem that disappears there comes from one of the items that were turned off. To pinpoint which one, use the check for that item: `/context` for what loaded into the context window, `/mcp` for MCP servers and their status, or `/hooks` for hook configurations.